**Do agents and sessions need a beta header in `ant`?**

Fetching an agent from the Claude API involves the `anthropic-beta` header, because agents are a beta resource, as are sessions, deployments and environments. With the `ant` CLI there is nothing to type for it:

```bash
ant beta:agents retrieve --agent-id agent_01...
```

The CLI picks the header that suits the resource and sends it automatically. A developer who wants something other than that default, such as another schema version, overrides it with `--beta <header>`. The automatic behavior belongs to the namespace that holds these resources, the `beta:` prefix.